**Monitoring backlog when the on-demand orchestrator is running**

Sessions waiting for a runner form the backlog of a Claude Code self-hosted environment. If the environment runs the on-demand orchestrator, which starts runners as sessions queue, Prometheus can track that backlog through two series. Read queue depth from the first, and set an alert that fires when the second exceeds zero:

```text
claude_code_self_hosted_orchestrator_pool_pending_sessions
claude_code_self_hosted_orchestrator_queue_circuit_broken_sessions
```

An environment without the orchestrator has neither series. Team and Enterprise plans have self-hosted environments in public beta.